A Zoom app that manages floor maps, desk assignments, workspace assets or the workspaces themselves goes beyond `workspace:write`, the classic OAuth permission limited to workspace settings and reservation create, update and delete. The account-level counterpart lists 16 APIs: those four, plus create, update and delete a workspace; create, edit and delete an asset; add or update and delete a floor map; set and delete a desk assignment; set a Workspace Calendar Free/Busy Event; and check in/out of a reservation. The Zoom plugin in `anthropics/knowledge-work-plugins` names this scope `workspace:write:admin`.